**Our integration test asserts that every piece of text from the agent arrives as an `agent.message` event. Should that assertion stay for Claude Managed Agents sessions with async tools?**

Remove it for those sessions. Async tools, a setting chosen at session creation in Claude Managed Agents (beta), let the agent keep working while tool calls run, making those calls from short scripts that it writes. A client for such a session shouldn't depend on an `agent.message` event for all of the agent's text.

The event can still appear, for example when the agent responds to a message that you send while a call is open. What changes is the expectation of completeness, so any client logic that assumes all text comes through `agent.message` needs updating along with the test.